**Is there SDK support for customer-owned storage, or do I need raw HTTP?**

*I'd like to look up a single S3 destination for Enterprise Frontier Safeguards in a Python notebook, ideally without a new set of credentials.*

The Python SDK has a method for this Admin API request, under `client.beta.organization.external_storage`. Pass the storage destination's ID:

```python
client = anthropic.Anthropic()

storage = client.beta.organization.external_storage.retrieve(
    "estrg_01SDCCSbTxrXDpWc1phhtcfK"
)

print(f"status: {storage.status.type}")
```

The printed value is the Amazon S3 bucket's lifecycle state: `pending_configuration`, `available`, `active`, or `draining`. Authenticate with the same credentials that apply to setting up customer-owned storage. Keep in mind that Enterprise Frontier Safeguards (EFS) is in beta.